Four lawyers at a construction company review NDAs, and each one's write-up looks different, which slows down the project managers who read them. Their team lead, Olumide, has already saved his preferred process in Claude as a skill named `nda-first-review`. A skill packages a process so Claude can repeat it.

Sharing the skill gives everyone the same format. On Team and Enterprise plans, Olumide can share it with the other reviewers, unless skill sharing is off for his organization. Each colleague can then run it on their own NDAs and get reviews laid out the way his are. A reviewer turns the shared skill on and types `/nda-first-review` to use it. Shared skills are view-only, so the steps they run are the ones Olumide wrote.